# Comparison: three Telnyx AI skills and the evidence they examine

Telnyx AI, a plugin in the Claude marketplace, includes skills that look at different kinds of Telnyx evidence. The table compares `conversation-quality`, `assistant-diff` and `telnyx-messaging`.

| Skill | What it examines | What it does or covers |
|---|---|---|
| `conversation-quality` | Synthetic Telnyx conversation quality records | Counts reported errors and compares measured p95 response latencies against a chosen threshold |
| `assistant-diff` | Two synthetic Telnyx AI assistant configuration snapshots | Compares them for model, tags and webhook timeout changes |
| `telnyx-messaging` | SMS and MMS delivery evidence | Diagnoses, offline, the case where the application counted an accepted message as delivered |

In the table, synthetic means sample data rather than real data, and p95 is the 95th percentile of the measured latencies.

Settings and outcomes are kept apart. The plugin's listing says of `assistant-diff`: "Use for configuration review, not conversation performance." Someone asking whether the webhook timeout differs between two sample snapshots is asking a configuration question, and `assistant-diff` fits. Someone asking how many errors a set of sample quality records reports, or whether its p95 latency exceeds a threshold they picked, needs `conversation-quality` instead.

The third skill moves away from assistants altogether. `telnyx-messaging` is an offline Telnyx diagnostic for text and multimedia messages, and its scenario is an application that treated a message's acceptance as if it were delivery.